`commonHandler` is the second handler that the Zoom plugin's iOS JS bridge pattern assigns to `window.zoomCampaignSdk.native`, alongside `exitHandler`. Its `handle` function accepts an event argument `e`, serializes it with `JSON.stringify`, and posts the resulting string to the native message handler `commonMessageHandler`. The pattern comes from the virtual-agent skill in Anthropic's knowledge-work-plugins repository.

```javascript
commonHandler: { handle: function(e) { window.webkit.messageHandlers.commonMessageHandler.postMessage(JSON.stringify(e)); } }
```